Sofia, a front-end engineer, keeps finding colors typed directly into stylesheets and margins picked by eye. She also suspects that some inputs lack written guidance. She wants numbers showing how widespread both problems are.

Two tables in the audit template of the design-system skill, part of Anthropic's Design plugin, measure this. Token coverage compares the defined design tokens, the system's atomic visual values, with hardcoded values found: hardcoded hex for colors, arbitrary values for spacing, and custom fonts or sizes for typography. Component completeness rates each component on its states, variants and docs, with a score out of 10. The template's example rows look like this:

```markdown
| Component | States | Variants | Docs | Score |
|---|---|---|---|---|
| Button | ✅ | ✅ | ⚠️ | 8/10 |
| Input | ✅ | ⚠️ | ❌ | 5/10 |
```

Sofia gets both tables by running `/design-system audit`.